**Q: Our gateway logs show the same Claude Tag token on several requests, plus other tokens at the same moment. Shouldn't it be one fresh token per call?**

That pattern is expected for gateway connections in Federated agent access. Claude reuses an identity token for a session's requests to the same gateway for about five minutes, or until the gateway answers 401 to it. A busy session can also use many tokens at the same time, which explains the overlap you see. Each token is valid for 10 minutes from when it was issued. The other three connection types work differently: AWS role, Google Cloud identity, and authorization server connections use a token for one exchange.